**Q: I fixed the log group name and the IAM permissions on the long-horizon coding agent demo, and CloudWatch still shows nothing from my Python logging. Did anyone else hit this?**

Yes. LEARNINGS.md in Anthropic's archived GitHub repository anthropics/riv2025-long-horizon-coding-agent-demo, the agent demo built for AWS re:Invent 2025, recorded this symptom. Python `logger.info()` calls made inside the agent container might not appear in CloudWatch, even after the `-DEFAULT` log group suffix and the IAM permissions had been fixed. The `otel-rt-logs` log stream did get created, which confirmed that the ADOT sidecar (the AWS Distro for OpenTelemetry process running beside the container) had initialized. That stream nevertheless stayed empty, so its existence showed only that the sidecar had started, not that logs were flowing.